**Q: I've been doing backend work a long time, and some problems are design questions with no stack trace to paste. Does Anthropic have advice for using Claude on those?**

It does. Anthropic's October 2025 article "Fix software bugs faster with Claude" notes that some bugs require structured reasoning rather than direct debugging, and among its Claude Code guidance it suggests prompts such as:

- "Think through concurrency issues if two users trigger checkout simultaneously"
- "What breaks if we shorten token expiry from 24 hours to 15 minutes?"

According to Anthropic, the response breaks the problem down systematically, identifies race conditions (bugs that depend on the timing of concurrent operations) and suggests mitigation strategies.